**All requirements at the start, or piece by piece?**

A developer assigning a feature to a coding agent can either reveal the requirements gradually or hand over the whole specification at once and step back. The second approach is the one under which Claude Opus 5 performs best. The model completes full tasks, so the result is finished work rather than stubs or placeholders waiting to be filled in.